**Q: My Claude Code skill mentions a price of $1.00, and the `$1` got swapped for one of my arguments! How do I keep the dollar sign?**

Put one backslash directly before it in `SKILL.md`: `\$1.00`. The escape works for a `$` that comes before a digit, before `ARGUMENTS`, or before an argument name declared in the `arguments` frontmatter list. A backslash ahead of any other `$` is left as it is.

Two limits apply. Only a single backslash escapes the token: `\\$1` keeps both backslashes, and `$1` still expands to the argument value. The escape also covers only argument placeholders, so a backslash won't stop Claude Code from substituting a `${CLAUDE_*}` variable, such as `${CLAUDE_SESSION_ID}`, wherever that variable applies.